**Q: I assumed a long worksheet from `k12-lesson-differentiation` would be one tall artboard that gets split at print time. True?**

It isn't. In the Design canvas that Anthropic's `k12-lesson-differentiation` skill describes, worksheets are always fixed pages, never tall or flowing ones. Every printed page is its own fixed US-Letter artboard of 816 × 1056, one artboard per sheet of paper, laid out left to right in reading order. Each artboard is named for its document and page number, so a two-page worksheet looks like this:

```
worksheet_group_a-p1
worksheet_group_a-p2
```

The artboard's title is the document's plain name, for example "Group A worksheet".